**Q: The combined result of my Claude Managed Agents workflow run looks off. Can I see what one particular agent in the run did, or only the run as a whole?**

Both levels are visible. A workflow run is the server's background execution of a program that the agent wrote to coordinate many agents. Events about the run arrive on the session's event stream, so that is where you follow the run overall.

For a single agent, look at its session thread. Each agent in the run works in one, and every agent's session thread has an event stream of its own. You can list the threads, read them and stream them.

Managed Agents is a beta feature (`managed-agents-2026-04-01`). Workflow runs depend on the `multiagent_20261001` type, which Amazon Bedrock doesn't provide.